The Anthropic Console, Anthropic's developer console, gained two capabilities on October 14, 2024: improving prompts and managing examples directly inside the console. The first lets Claude automatically refine a developer's prompt, and the second handles the examples attached to it. Anthropic said the features make it easier to apply prompt engineering best practices and to build more reliable AI applications.